**What residual risk do I report after adding approval gates?**

*Our async-tool agent on Claude Platform now checks approvals and payee lists in code. My lead wants to know what's left.*

Tool output can't get past those checks. It can still change which approved step or which listed value Claude uses, and when Claude uses it. Three practices reduce that remaining risk, though none removes it:

- Treat all tool output as untrusted.
- Have your code say where third-party text came from, in the result that passes it on.
- Escape angle brackets in third-party text, turning `<` into `&lt;` and `>` into `&gt;`. Skip this for text Claude must see exactly, such as source code it edits.

Report the risk as lowered rather than eliminated.